How do you learn whether an agent went beyond what you granted it when its transcript is too long for anyone on your team to read? With Claude Managed Agents (beta), you can run a separate job that passes each session's events to Claude after they are written, and the review flags such behavior. This optional job is called an offline reviewer. You operate it, and it is not part of the sessions it examines. Working code, a prompt, and setup steps are in the Claude Cookbook's security review recipe.